**Q: I've got Developer Tools open in Claude Desktop, and the element tree is huge. I clicked into the first iframe I found under my tool call, but my MCP App's markup isn't there. Where is it hiding?**

Go one level deeper. Claude Desktop uses two iframes for an MCP App, one placed inside the other, and your app is the content loaded into the inner one. The outer iframe you stopped at is only the first of the pair. Start by inspecting the element for the tool call in the conversation, find the iframe there, expand it, and look for the second iframe nested within it. That inner iframe is where your app's own elements appear.